One platform offers exactly one version each of Haiku, Sonnet, Opus and Fable, with no Mythos at all, for keeping thinking valid after the API summarizes older turns. The versions are Claude Haiku 5.5, Claude Sonnet 5.5, Claude Opus 5.5 and Claude Fable 5.1. Claude Sonnet 5.6, Claude Opus 5.6, Claude Fable 5.2 and Claude Mythos 5.1 and 5.2 are left off. This is the compaction and preserved thinking beta as Amazon Bedrock's Messages API lists it.